Kwame inherited a Linux workstation from a colleague who supposedly set up Claude Code, but `claude` gives `command not found`. His instinct is to start editing shell configuration files. A better first move is to find out whether the program is on the machine at all:

```bash
ls -la ~/.local/bin/claude
```

This check applies to macOS and Linux, where the native installer places Claude Code at that path. A listing for the file means the program is present, and the next thing to examine is PATH.

`No such file or directory` means there is no native install, and the response depends on history. If Claude Code was never installed another way, Kwame installs it. If his colleague used npm, Homebrew, or a Linux package manager, he checks for conflicting installations instead.